Dev, an integration engineer, needs one organization webhook to send an extra beta value in its API requests. He also wonders whether he has to list the webhook feature's own beta value by hand.

The optional `betas` argument of `anthropic_beta_organization_webhook`, in the Anthropic Terraform provider, handles the first need. It is a List of String, and its entries go into the `anthropic-beta` header. They are added on top of two other sources: `webhooks-2026-10-07`, which is always sent, and whatever the provider's own `betas` setting contains. Dev therefore doesn't need to write `webhooks-2026-10-07` himself. He lists only the additional values that this resource needs and that the provider-level list doesn't already include.